Phase 3 (Clarifying Questions) of the `/feature-dev` workflow, part of Anthropic's feature-dev plugin for Claude Code, aims to fill in gaps and resolve ambiguities. When it asks too many questions, the plugin's README offers three remedies: be more specific in the initial feature request, provide context about constraints upfront, and say "whatever you think is best" if there is truly no preference.